`kubectl delete secret` removes the stored credentials of a Helm-deployed MCP tunnel on Claude Platform (research preview) at teardown:

```bash
kubectl -n mcp-tunnel delete secret \
  mcp-tunnel mcp-tunnel-token mcp-tunnel-cert \
  --ignore-not-found
```

Which Secrets exist depends on the setup path. With programmatic access, the setup component created one Secret named after the release, here `mcp-tunnel`. Without programmatic access, the operator created `mcp-tunnel-token` and `mcp-tunnel-cert`. The command deletes whichever apply.